`enrollment` is the coverage timeline in the canonical schema used by the fraud-detection skill of Anthropic's anthropics/healthcare repository. Each row stands for one contiguous coverage span. The table has seven columns: `bene_id`, `plan_id`, `program`, `enrolled_state`, `effective_from`, `effective_to` and `term_reason`. Like the `members` table, it is loaded from the payer's member master / 834 enrollment feed and not from claims.